**Two Google Cloud offerings of Claude, two opening moves**

Claude Models on Google Cloud (Anthropic managed) and Claude Models on Google Cloud (Google managed) each take a developer to a first request, but they begin differently. With the Anthropic managed offering, where Anthropic operates the Claude API, the first step is to set up the account. With the Google managed offering, where Google operates Claude models as part of Google Cloud's Agent Platform, the first step is to install an SDK. The difference is one of starting point: both offerings use the Anthropic SDK for the developer's language.